Fifty-six minutes, with no human administrator involved, is how long one Saturday evening incident in home care took to handle, according to an Anthropic case study. An elderly patient had fallen at home and declined hospital transport after EMS cleared her. When the on-call administrator did not answer the escalation, her son was notified, a wellness check was arranged, the family was kept updated, and each step was recorded. The system that chose to notify the son was Zingage, whose agents run on Claude.